# Architecture decision record: automating a desktop inventory app with Claude Sonnet 5

**Context.** Warehouse staff re-key stock counts into a desktop application. We want an agent on Claude Sonnet 5 to do this with computer use, the capability in which the model works from images of the screen that we send it.

**Decision 1: use computer use, not the browser tool.** Claude Sonnet 5 also supports the browser use tool, `browser_toolset_20260801`. That tool is meant for tasks inside webpages, and our target is a desktop program, so we set it aside. We would reconsider it if the vendor moved the application to the web.

**Decision 2: adopt `computer_toolset_20260801`.** The model supports computer use through two identifiers: the toolset `computer_toolset_20260801` and the tool version `computer_20251124`. Both are valid on Claude Sonnet 5. We standardize on the toolset so that the team maintains a single configuration.

**Decision 3: send images at 1080p.** Computer use on Claude Sonnet 5 works across resolutions up to a maximum of 2576px / 3.75MP. We do not default to that ceiling, because Anthropic's internal computer use testing shows that 1080p gives a good balance of performance and cost.

**Alternative kept in reserve.** If this workload becomes particularly cost-sensitive, we will drop to 720p or 1366×768. Both are lower-cost options that still perform strongly on this model.

**Consequences.** The capture component must be able to produce 1080p, 720p and 1366×768 images, and it must never produce one above 2576px / 3.75MP.